**`/resume` picker scope in Claude Code**

The `/resume` picker, which lists Claude Code sessions to go back to, got a new default in version 2.1.108 (April 14, 2026). It opened on sessions from the current directory. Pressing `Ctrl+A` in the picker widened the list so that it showed sessions from all projects instead of the current directory alone.